# Questions and answers: planning an Inference hooks rollout

*Inference hooks ask an organization's AI security server, an HTTPS service it or its vendor runs, to allow or deny governed Claude requests.*

**Does our organization qualify, and who does the setup?**
The feature is limited to Claude Enterprise. The person configuring it needs `organization:manage` in claude.ai, so it has to be an Owner or the Primary owner; no other role has that permission.

**Will people be blocked on the first day?**
They don't have to be. Shadow mode lets you watch the verdicts your server gives on live traffic while none of them is enforced.

**Can we inspect just some traffic?**
Yes. Set a rollout percentage, and that fraction of requests is inspected.

**Can a team be left out?**
Exclusions handle this, with a condition. They exempt only members who are set to **Custom roles** and who are assigned one of the roles you chose.

**What should we decide about outages?**
Pick a failure handling setting. It governs the result when the server is unreachable, returns an error, or overruns the timeout. One option blocks the request, and the other lets it continue with no inspection.

**Once enforcement is on, which parts of a tool-using task are covered?**
Take a Cowork request where Claude calls an O365 MCP connector. Three points wait on a verdict: the incoming prompt, the tool call, and the tool result coming back. The tool call counts only if **Validate tool calls** is on. The answer Claude finally returns to the application isn't hooked today, so a rollout plan shouldn't count on inspecting it at that point.